Three quote-building sessions closed on the same afternoon at a catering company. One was archived, one was deleted, and one crashed and was archived afterward. Next morning the developer finds that only the crashed one still occupies disk, and suspects broken cleanup.

Cleanup worked as designed. With self-hosted Claude Managed Agents on Docker Compose, each session's files sit on its own `/workspace` volume, and the stack removes that volume with everything in it on a schedule:

- Archived session: within about 1 hour.
- Deleted session: within about 2 hours.
- Session ended by a failure: 7 days after its last turn, even if you archive it.

Menus and quotes should be uploaded or pushed before archiving or deleting. The failed session's files remain for that week, and archiving does not shorten it.